To save his colleagues a setup step, a platform engineer named Dmitri pastes the team's cloud provider API key into the web page where he manages Claude Desktop settings. The page won't save it.

That refusal is how the Enterprise Admin Console is meant to work. Anthropic doesn't store credentials for the inference provider or for MCP servers, such as API keys, bearer tokens, and secrets, and the console refuses to save a credential that it recognizes. Dmitri should keep the key on users' devices.

One exception exists: the client secret of a Google Desktop-app OAuth client, which Google doesn't treat as confidential. An administrator can enter one for Google sign-in to the inference provider, or for a managed MCP server that signs in with Google, and Anthropic stores it. Every other credential belongs on users' devices.